A capped retry loop belongs in any client that uses strict tool use or structured outputs with Claude Opus 5.6. In rare cases the model's response fails to match the schema, and the client should discard it and try again, but only a limited number of times. A client on Amazon Bedrock sees the mismatch as an error. Elsewhere, the signal to watch for is the stop reason `schema_enforcement_failed`.